Twenty minutes into a GitHub Actions job, an OIDC identity token fetched in the first step has already expired, since GitHub-issued tokens last only about 5 minutes from issuance. A job that authenticates to the Claude API through Workload Identity Federation (WIF) can still get a fresh one at that point or any other. The token-request endpoint that the runner exposes as `ACTIONS_ID_TOKEN_REQUEST_URL` stays valid for the whole job.